To learn who started which contract-summary agent, a small legal-tech team has been asking everyone to note their runs in a spreadsheet. Company logins are now configured on the server, and the team wants to know how clients send them and whether the logs name the caller.

With single sign-on on a self-hosted Claude Managed Agents server, the client puts the token from the OpenID Connect (OIDC) identity provider in a request header:

```
Authorization: Bearer <token>
```

Any route that accepts the server API key, the server's shared key, accepts this header too.

For each request that a token authenticated, the server logs three things: `auth=oidc`, the `name` from the issuer's entry under `auth.issuers`, and the caller's subject, written as `sub=`. Searching the logs for `auth=oidc` after restarting the servers is a way to check that sign-in works and to see which subject made each request.